`anthropic-version` and `anthropic-beta` are the two optional headers that List Bundle Domains accepts. This beta Claude API endpoint lists the hosts a Claude Tag Bundle allows or blocks. `anthropic-version` takes a string, and `anthropic-beta` takes an array of AnthropicBeta values. The example request for the endpoint sends them as follows:

```
anthropic-version: 2026-10-21
anthropic-beta: experimental-claude-tag-2026-10-21
```